**Services that believe session metadata**

Suppose an internal service decides who is calling by reading session metadata from a header or an agent token. Under self-hosted Claude Managed Agents 0.20.0, some users can set that metadata themselves and appear to be another person. A deployment with such a service should narrow the group with this ability to trusted people. The ability comes with the `developer` role.